# Checklist for Moving a Claude Application to a Newer Model Version

Use this list when the Claude model behind your application has a successor.

**1. Test the upgrade before other tradeoffs.** When you balance cost against intelligence on Claude Platform, the newer version is the first thing to try. Only when your model has no newer version do you begin with an effort sweep, which means trying different effort levels on the model you have.

**2. Assume the prompts need attention.** Model generations react to the same wording in different ways, so a long-lived prompt collects passages aimed at models you have left behind. Auditing at every model change, and against the model you run today, is a free win: it lowers spend without lowering quality.

**3. Run the audit.** Claude Code includes the Claude API skill, which has a `prompt-audit` command. Type it inside Claude Code:

```text
/claude-api prompt-audit
```

It reads the project's prompts and request code, then reports what was written for a different model.

**4. Widen the scope.** Tool descriptions and skills tend to carry the same leftovers, so audit them as well.

**5. Know what has been measured.** Anthropic ran a support-desk evaluation across two migrations between earlier models:

| Migration | Result |
| --- | --- |
| Claude Opus 4.8 to Claude Opus 5, prompts unchanged | Higher cost per ticket, same accuracy |
| The same migration, prompts audited | Cheaper than unaudited and more accurate, with the gain outside the noise |
| Claude Sonnet 4.6 to Claude Sonnet 5, prompts audited | Lower cost per ticket, same accuracy |